One company may have an organization for people using Claude apps, called a Claude Enterprise organization, and another for building with the Claude API, called a Claude Console organization. Both kinds can be linked under a single holder, the parent organization, which normally comes with Claude Enterprise. A Claude Console organization can also exist on its own, with no parent above it.